"How widely will this be used?" A cell biologist reads the question in a review of her study on a basic cellular mechanism and has no honest answer, because she never meant to produce a tool.

Anthropic's bio-research plugin diagnoses this in the Optimization Function Selection reference of its scientific-problem-selection skill. Breadth of use is a technology development metric, and the reviewers are applying it to basic science, which should be judged on how much was learned and how general or fundamental the object of study is. The recommended fix is to frame the work explicitly as basic science and to lead with this sentence: "This updates our understanding of [fundamental process], which is conserved across [many systems]." She fills in the process she studied and the systems that share it, and puts that claim at the front of her revision so the right framework is set first.